Switching between quick renames and hard debugging all day, Greta, a firmware engineer, would like a key press that changes how hard the model works without typing a command. Claude Code 2.1.354 added Shift+Up/Down to set effort. In Apple Terminal the keys differ: Greta presses Ctrl+X and then = or -.

The shortcut has limits that depend on how Claude Code connects. On clouds it works for the newest models only. It isn't available on the Claude apps gateway, nor on the Claude API when telemetry is off. Claude Code's changelog links the addition to issue anthropics/claude-code#61904. The release also names the `/effort` command as a way to set the level.